A music-streaming service already splits its coding tickets between thorough and cheap settings of Claude Opus 5.5. A proposal on the table would replace that split with a lead model directing smaller helpers.

Anthropic compared these options on 134 coding tasks on Claude Managed Agents, October 21 to 23, 2026. Sending a share of tasks to `low` effort and the rest to `medium` gives a straight line of cost against pass rate between those two results. That line is a calculation, not a run.

At their own cost, setups with Claude Haiku 5.5 subagents passed 0.5 percentage points more than the line with a delegation prompt (interval 2.3 fewer to 3.2 more) and 1.1 more without one (1.2 fewer to 3.3 more). Both intervals span zero, so subagents landed neither above nor below the line. This benchmark shows no clear gain from the rebuild.